# Code review: a draft Claude Code GitHub Action step

A contributor proposed this job for a scheduled issue summary that runs through the Claude Code GitHub Action:

```yaml
permissions:
  contents: write
  pull-requests: write
  issues: write
  id-token: write
steps:
  - uses: anthropics/claude-code-action@v1
    with:
      anthropic_api_key: "PASTED-KEY-VALUE"
      display_report: "true"
      prompt: "Summarize the open issues in ${{ github.repository }}"
      claude_args: '--allowedTools "mcp__github__list_issues"'
```

**Blocking: the key is in the file.** API keys and OAuth tokens must never be committed to a repository. Save the value as a GitHub Secret and point to it:

```yaml
anthropic_api_key: ${{ secrets.ANTHROPIC_API_KEY }}
```

**Blocking: permissions are wider than the task.** A workflow should hold just the permissions that it needs. This job only reads, so `contents: read`, `issues: read` and `id-token: write` cover it. In workflows where Claude does change code, a person should review those changes before they are merged.

**Question: who writes these issues?** Setting `display_report: "true"` places Claude's report in the run's summary, where everyone able to view the run can read it. The setting is appropriate only if we trust all the people who write the commits and issues that Claude reads. If we don't, remove the line.

**Suggestion: record our standards once.** The description mentions a follow-up workflow in which Claude opens pull requests. Before that lands, add a `CLAUDE.md` file at the repository root with our code style guidelines, review criteria, project-specific rules and preferred patterns. Claude applies those guidelines when it creates PRs and answers requests.